Which plugins are loaded, what the MCP servers are, where terminal focus stands, and what permission mode and rules are set: a Claude Code mod, meaning a plugin extension that uses `$` calls, can look up each of these from release 2.1.333 onward. Access is read-only. The information is exposed as `$.state` values under `plugin: "engine"`.